**Working in a hand-made worktree from start to cleanup**

Suppose you created a second checkout of your repository at `../project-feature-a` with `git worktree add` and want Claude Code to work there. Moving into that directory and running `claude` begins the session. Later you may want to see which worktrees exist, and once the work is done, to delete this one. Both jobs belong to Git's `git worktree` subcommands, `list` and `remove`:

```bash
cd ../project-feature-a
claude
```

```bash
git worktree list
git worktree remove ../project-feature-a
```